Validation and safety scanning are triggered by the act of sending a plugin in. Anthropic's changelog tells developers, "Each submission is validated and safety-scanned as soon as you send it." The statement describes plugins submitted through the new submission portal for the Claude directory, which developers on paid Claude plans can use.